**Q: I've been treating the end of the initial term as the anchor for cancel-by dates. The renewal-tracker skill does the same for contracts that renew every year, doesn't it?**

No. For rolling renewals, the renewal-tracker skill in the commercial-legal plugin of Anthropic's claude-for-legal repository keeps `initial_term_end` for the record but computes cancel-by dates from `current_term_end`, which rolls forward after each auto-renewal. After year one, only the current term end yields a correct date. When the cancel window passes with no notice given, the skill has Claude propose updated values and ask for confirmation with this prompt:

> This contract auto-renewed on [date]. Update the register: new `current_term_end` is [date + renewal period], new `cancel_by_effective` is [computed], new `send_by_effective` is [computed]. Confirm?